`passthrough` is the `access_type` value that marks a Claude Platform user profile as belonging to a company that buys API access from you, such as through your gateway. It is not the default, so the create request has to include it, as in this Python SDK call:

```python
client = anthropic.Anthropic()

profile = client.user_profiles.create(access_type="passthrough")
```

No other situation makes a user profile field mandatory. A request without `access_type` produces `application`, the value meant for an end customer who uses your product.